**The tidy-up script kept the wrong twin**

A furniture assembly helper reads manuals from manufacturers' sites. A script treated `www.example.com` and `example.com` as the same thing and deleted the shorter one. Since then, links without the prefix are refused.

Claude Managed Agents (beta header `managed-agents-2026-04-01`) gives `www.` no special meaning in the `allowed_domains` and `blocked_domains` lists of the `web_search` and `web_fetch` tools. It is a subdomain like any other, so `www.example.com` does not cover `example.com`. The bare domain matches itself and all of its subdomains, which includes the `www.` host.

The script should therefore keep the bare name:

```python
{"name": "web_fetch", "allowed_domains": ["example.com"]}
```

The cleanup was not required in the first place. A domain may appear only once in a list, but these two names count as different domains, so a list with both passes the duplicate rule.